A satellite-imagery startup built a private root last week solely for Claude's route to its tile-search tools. The key is 3,072-bit RSA, and the developer has heard conflicting claims about whether that is allowed.

The answer depends on the certificate option chosen for the MCP tunnel in Claude Enterprise, because the key rule for the certificate authority (CA) differs between them:

| Certificate option | Accepted CA key |
| --- | --- |
| **Your own server certificate** | RSA of 2,048 bits or larger, or ECDSA |
| **Your own CA** | ECDSA only, without a passphrase |

The 3,072-bit RSA root meets the key rule under **Your own server certificate**. Under **Your own CA**, no RSA size qualifies, and the startup would need a different root. ECDSA P-384 is the choice for a new CA.